**Who can sign up when Enterprise Frontier Safeguards is offered?**

Sales at a logistics software firm wants one sign-up rule for its open dispatch chat and its one-click shipment summary, both offered with Enterprise Frontier Safeguards (EFS). Claude Platform sets separate EFS requirements for each offering's classification.

The chat is promptable, with open-ended instructions and output, so each of the firm's customers ("end customers") must be eligible for EFS when first served with EFS. Others can still be served with standard data retention and human review.

The summary is non-promptable if the product enforces that only the firm writes the instructions. With EFS on Claude Platform, it can serve all its end customers, and only those who store their own safety data and review their own Safety Cases must be eligible. On a cloud platform, including Claude Platform on AWS, start with the requirements for each kind of offering.

Classification also sets how many user profiles are needed.